After pushing a configuration change on Monday, a desktop support technician hears that one accountant's Claude Desktop behaves just as before. The app has been open since last week, and the technician wants proof of what the laptop is using.

The change set `inferenceGatewayAutoModeServerChecks` to `false`, which turns off **Server-side Auto mode checks**, the review of Auto mode actions by the model provider behind an LLM gateway. A change to this key takes effect once each user quits and reopens Claude Desktop, so the accountant does that first.

To confirm the result, the technician goes to **Help > Troubleshooting > Generate Diagnostic Report** and selects **Export to file**. In the saved `.zip` file, `managed-config.txt` lists this line when the setting is off:

```
inferenceGatewayAutoModeServerChecks = false
```

Claude Code's built-in safety check then reviews Auto mode's actions until it ends on February 16, 2027.